**Q: I have pass counts and costs for several Claude model and effort setups. How do I compute which ones are actually worth keeping?**

Compute a Pareto frontier, the set of configurations giving the best quality at or below each cost. The Claude Cookbook notebook "Cost Optimization on the Claude API" (August 9, 2026) does this in Python. For each configuration it averages over trials to get `m`, the mean pass count, and `c`, the mean cost per 10,000 tasks. It then sorts cheapest first and flags only points that raise the best mean pass seen so far:

```python
best = -1
for p in sorted(pts, key=lambda p: p["c"]):
    p["front"], best = p["m"] > best, max(best, p["m"])
```

The comparison is strict, so a costlier configuration that merely ties the best score stays off the frontier.